**Q: New to the Claude Agent SDK here. Someone told me Claude gets "nudged" about its task list and told when files change. Is that real, and when does it happen?**

Both are real. They are system reminders, meaning text that Claude Code adds to the conversation alongside the prompts your code sends.

The task list nudge exists only in a session that has the task-tracking tools. It is a prompt to update the task list, added when Claude hasn't touched the list for several turns.

The file-changed note concerns a file that Claude edited earlier in the session. When that file has since changed on disk, Claude Code adds a note saying so.

Setting `CLAUDE_CODE_DISABLE_ATTACHMENTS=1` stops both, though it also removes the skill list and the expansion of `@` file mentions.